**I half remember that Didit's Claude plugin has a group of tools just for compliance. Is that so, and what are they called?**

You remember correctly. Five tools in Didit's Claude marketplace listing share the `didit_compliance_` prefix. Two have "workflow" in their names: `didit_compliance_check_workflow` and `didit_compliance_generate_workflow`. The remaining three are `didit_compliance_interview_next`, `didit_compliance_profile_set` and `didit_compliance_requirements`. All five belong to the Didit MCP server, which the listing describes as giving Claude access to a complete identity and fraud stack over natural language.